A finance associate named Tomás wrote a query that summarizes refund rates by region and compares two quarters. The rates look odd, and he suspects the arithmetic rather than the data.

Three of the calculation checks in the `/validate-data` skill, part of the data plugin in Anthropic's knowledge-work-plugins repository, apply to his query. The aggregation logic check confirms that GROUP BY includes all non-aggregated columns and that the aggregation level matches the analysis grain, which for Tomás means regions. The denominator check confirms that rate and percentage calculations divide by the right number and that denominators are non-zero. The date alignment check confirms that compared periods have the same length, with partial periods either excluded or noted.

Tomás can run `/validate-data` on his SQL query and its results, which the skill accepts as one form of analysis to review.